**Headless Claude Code run needs `npm test`. How do I pre-approve that command?**

Add an allow rule, which names a call to approve in advance. With `claude -p`, pass it through `--allowedTools`:

```bash
claude -p "run the test suite" --allowedTools "Bash(npm test)"
```

In an Agent SDK program, put the same kind of list in your SDK's allowed-tools option.

Listing matters because, from Claude Code v2.1.302 on, `claude -p` and Agent SDK runs with no permission mode set start in Manual mode (`default`). There, a call needing approval is denied unless an allow rule, hook, `canUseTool` callback, or `--permission-prompt-tool` approves it. If you'd prefer not to write a list, the alternative is auto mode, where a classifier model reviews calls.